`connect()` and `postMessage()` are the Zoom Apps SDK methods used together to sync two instances of the same Zoom App. Two instances can run simultaneously, one in the Zoom main client and one in a meeting. The Zoom plugin's `zoom-apps-sdk` skill gives a typical pattern: do the pre-meeting setup in the main client, then use it in the meeting. The skill's `examples/app-communication.md` file covers this messaging between instances.